**Getting ready to measure Claude on a task**

A product manager at a language school plans to have Claude sort student messages by topic. So far, her only check has been trying a few messages that came to mind, and she wants to know what to prepare before a proper evaluation.

Two preparation steps are named in the evaluation of the Claude Cookbook's Retrieval Augmented Generation guide (July 2, 2024). One is developing test cases. The other is reviewing Anthropic's guide to developing test cases. For her, that means writing a set of test cases for message sorting and consulting Anthropic's guide on how to build them.

Prompt writing does not substitute for the second step. In the guide's recorded run, the judge model, Claude 3.5 Sonnet, marked an answer incorrect because it listed "build a strong input prompt" in place of reviewing Anthropic's guide.